**Walk me through ncr-writeup, start to finish.**

The ncr-writeup skill in Anthropic's Claude for Manufacturing plugin gives this quick-start sequence for a nonconformance report (NCR):

1. Capture the finding in structured form.
2. Cite the requirement, flagging the NCR as blocking if none can be located.
3. Scope the suspect quantity and show the reasoning behind the scope.
4. Locate the parts across all five locations.
5. Recommend containment per location, ordered by urgency.
6. Search history now, meaning prior NCRs and CAPAs, and check whether the earlier fix held.
7. If parts are at a customer, draft the escape notification against its clock.
8. Write the register row and update the Quality Register.

Closing an NCR is handled separately as the user's decision.